**What does a successful reply from Get Bundle Plugins look like? Need a sample for a test fixture.**

A 200 response from this beta Claude Tag endpoint of the Claude API, `GET /v1/organizations/claude_tag/bundles/{bundle_id}/plugins`, looks like this:

```json
{
  "bundle_id": "capp_011CZkZjLP1cWxj5EtMmdgbq",
  "plugin_ids": [
    "plugin_01JyHfbRkZvD1gW7oTqXc3Ne"
  ],
  "type": "bundle_plugins"
}
```

In this sample, the Bundle `capp_011CZkZjLP1cWxj5EtMmdgbq` holds a single Plugin, `plugin_01JyHfbRkZvD1gW7oTqXc3Ne`, and `type` is `"bundle_plugins"`. For wider test coverage, add a fixture with an empty `plugin_ids` array, which is what a Bundle with no Plugins returns. Also allow for entries without the `plugin_` prefix, since one added in claude.ai can have another form.